**Q: Someone told me `explicit_url` mode lifts Anthropic's URL restrictions in Workload Identity Federation. So can `jwks.url` use port 8443?**

The exemption covers `issuer_url`, not `jwks.url`. Anthropic's URL rules apply to the URLs it connects to: scheme `https`, port `443`, a public DNS hostname resolving to public IP addresses, and no IP literals. In `explicit_url` mode Anthropic fetches your JSON Web Key Set (JWKS) from `jwks.url`, so port 8443 isn't allowed there.

`issuer_url` is different. Anthropic never fetches it in `explicit_url` or `inline` mode, or in `discovery` mode when `jwks.discovery_base` is set. It only compares the value with the JWT's `iss` claim as a string, so in those cases `issuer_url` may use an internal hostname or a non-standard port.